# Troubleshooting: Cowork file-edit and plugin counts come back null in List User Activity

**Symptom.** A call to List User Activity (`GET /v1/organizations/analytics/users`, available to Claude Enterprise organizations with an API key that has the `read:analytics` scope) returns rows in which `cowork_metrics.file_edit_count` or `cowork_metrics.plugins_used_count` is null.

**Cause 1: the file-edit metrics are not enabled for the organization.** Six fields in `cowork_metrics` depend on them:

- `edit_tool_count`, `multi_edit_tool_count`, `notebook_edit_tool_count` and `write_tool_count` count successful calls to the Edit, MultiEdit, NotebookEdit and Write tools in Cowork sessions, one field per tool.
- `file_edit_count` counts successful file-edit calls across those four tools.
- `sessions_with_file_edits_count` counts distinct Cowork sessions that had at least one successful file-edit call.

All six are null while the file-edit metrics are not enabled. For `file_edit_count` the value in that state is null and never 0, so a null there says nothing about whether anyone edited a file.

**Cause 2: Cowork plugin-use metrics are not enabled for the organization.** This condition nulls `plugins_used_count` (total plugin invocations in Cowork sessions) and `distinct_plugins_used_count` (how many different plugins were used).

**Cause 3: the row is aggregated.** On aggregated rows, `sessions_with_file_edits_count` and `distinct_plugins_used_count` are null where a distinct count cannot be computed.

**Telling the causes apart.** Request one day with `date` and no `group_by[]`, so that each row describes one member. If `file_edit_count` and the four per-tool fields are null, check cause 1. If `plugins_used_count` is null, check cause 2. If only the two distinct counts were null on a grouped request, cause 3 fits.

**Related behavior.** When a request covers a date range, both of those distinct counts are approximate, with a typical error under 2%.